**Timeline: One Participant's Path Through the Protocol Template**

The NIH/FDA protocol template in the clinical-trial-protocol skill (Anthropic's anthropics/healthcare repository) mentions several points in time across Sections 4.4, 5 and 5.1. Placed in order, they trace a participant's involvement. Items drawn from example text are customizable guides.

**At least 1 month before screening.** In the example inclusion criteria, females of reproductive potential are already using highly effective contraception.

**Screening, if required.** The protocol should tell screening participants apart from enrolling participants. It should also determine whether a separate screening consent form covers the screening procedures.

**Study entry.** The nine-item example list asks for a signed and dated informed consent form and a stated willingness to comply with procedures and stay available for the study's duration. Age range, condition and laboratory ranges are angle-bracket placeholders to fill in.

**During the study.** The example criteria call for ability to take oral medication, adherence to the regimen, and adherence to the Lifestyle Considerations in section 5.3. Females of reproductive potential continue contraception, and males of reproductive potential use condoms or other methods ensuring effective contraception with a partner.

**After administration ends.** Contraception for females of reproductive potential continues for `<specify duration>` more weeks.

**Participant completion.** By the example text, this comes once the person finishes all phases, including the last visit or scheduled procedure in the Schedule of Activities (SoA) in Section 1.3.

**End of study.** The example places this at completion of the last SoA visit or procedure in the trial globally. Section 4.4's instruction treats a trial as completed when participants are no longer being examined or the last participant's last study visit has occurred.